A developer of a code-review bot knows only her daily token total, much of it read from the prompt cache, and plans to paste that figure into a request for more capacity.

The **Request higher limits** form in the Claude Console for Claude Platform on AWS wants something different, though rough estimates are fine:

- **Which models?**: the models needing higher limits.
- **Peak tokens per minute**: peak **Input** and **Output**, not daily totals, applied to each chosen model. She omits cache reads from **Input**, since for most models they don't count toward input-token limits.
- **What are you building, and why do you need higher limits?**: the use case and reason, plus any differing per-model numbers or need for a higher tier or spend cap.
- **Expected monthly spend**: a whole number of US dollars.
- **Contact email**: one address for the reply.